**The 3P update in Anthropic's internal-comms skill**

Anthropic's GitHub repository anthropics/skills holds skills, which are folders of instructions, scripts and resources that Claude loads dynamically to improve its performance on specialized tasks. One of these folders is internal-comms, and within it the file `skills/internal-comms/examples/3p-updates.md` instructs Claude on writing a 3P update. The name 3P stands for "Progress, Plans, Problems."

A 3P update represents the work of one team across a time period, and that period is almost always a single week. The update has three parts, named by the three words in the abbreviation: Progress, Plans and Problems.

The guide names the main audience as executives, leadership and other teammates. These readers have some context on what the team does, but not a lot. The update is meant to be very succinct and to the point, something a person can read in 30–60 seconds or less.

The team in question can be any size, ranging all the way up to the entire company. Size changes how detailed the items should be: the bigger the team, the less granular its tasks. The guide illustrates this with two cases. A mobile team's update might say "shipped feature" or "fixed bugs." A company-wide update would carry weightier items, such as "hired 20 new people" or "closed 10 new deals."